`## Materiality threshold` is the key part of the practice profile written by the cold-start-interview skill in Anthropic's regulatory-legal plugin (claude-for-legal repository). Its template sorts regulatory developments into three tiers, named "Always material", "Review-worthy" and "FYI", each with its own delivery timing:

```markdown
## Materiality threshold

**Always material (alert immediately):**
- Final rule from [specific regulators]
- Enforcement action in our sector
- Anything mentioning [company name]

**Review-worthy (weekly digest):**
- Proposed rules from watched regulators
- Enforcement action outside sector but related to our practices
- New guidance documents

**FYI (monthly roundup or not at all):**
- Speeches, blog posts, academic commentary
- Settlements with no novel theory
```